If OpenTelemetry traces from the Anthropic SDK show no Managed Agents turns, no server tools, no MCP connector tools, and no individual model runs within a request, that is expected, because SDK tracing alone does not capture them. Server tools and MCP connector tools are run by the Claude API. Getting any of these four into traces takes API tracing, on its own or combined with SDK tracing.